Sending a bot into an existing Zoom meeting and hosting a custom video session are separate goals that call for separate Zoom SDKs. For the first, where the bot runs without any UI and still appears as a visible participant, the choice is the Zoom Meeting SDK for Linux. For the second, where the role is a session participant and a custom UI may optionally be built, the choice is the Zoom Video SDK. This comparison comes from the `meeting-sdk/linux` skill of the partner-built Zoom plugin in the anthropics/knowledge-work-plugins repository on GitHub.